**Plugins page and plugin marketplaces**

The **Plugins** page of the Enterprise Admin Console manages plugin marketplaces for Claude Desktop 3P. In this kind of deployment, the app doesn't add Anthropic's or Salesforce's marketplaces on its own. An administrator chooses them from the page's **Add** menu, where they're listed under **Curated by Anthropic** or **From partners**.